**Q: Building a dashboard for environment work items and work stats, Claude Platform on AWS. Separate IAM action for that?**

No separate action is needed. `aws-external-anthropic:GetEnvironment` authorizes reading an environment together with its work items. It covers four routes:

- `GET /v1/environments/{id}` reads the environment.
- `GET /v1/environments/{id}/work` reads its work items.
- `GET /v1/environments/{id}/work/{work_id}` reads a single work item.
- `GET /v1/environments/{id}/work/stats` reads the work stats.

Two nearby routes fall outside it. Fetching the list of environments with `GET /v1/environments` requires `ListEnvironments`, which your dashboard needs if it enumerates them. The polling route, `GET /v1/environments/{id}/work/poll`, belongs to `ProcessEnvironmentWork`, the action meant for self-hosted sandbox workers.